**Our team keeps rebuilding the same automations separately. Does Gumloop let us work on an agent together and reuse what other people made?**

It does, going by Gumloop's Claude Marketplace listing. On this AI agent platform, teams share three things across the company: agents, skills and knowledge. The listing also describes a capability it calls "Build agents together," under which colleagues build, test and publish agents collaboratively. The joint work extends to improvement as well, since the listing says teams improve their agents together with shared knowledge and skills. For a team in your position, that means an agent can be developed with colleagues and shared across the company.